**Q: We'd like to keep our plugin's code under wraps until launch day. Do we have to make the GitHub repo public before Anthropic will even look at it?**

No. You can validate a plugin and submit it to Anthropic's directory through the developer portal at claude.ai/directory/manage while its repository is still private. The directory scans the plugin while it's private, so review can begin before you publish your code. The repository can't stay private for the listing itself, though: publishing the plugin and relisting it both need a public repository. The portal reads a private repository only if your connected GitHub account can push to it, you agree to upload the source to Anthropic, and the Claude GitHub App is installed on it and connected to your Claude organization.